Output tokens per summary, in Anthropic's cost estimate for legal summarization, is a figure that includes thinking tokens along with the summary text. For one sublease agreement, the estimate uses 6,200 output tokens on Claude Opus 5.5 and 3,100 on Claude Haiku 5.5. Across 1,000 summaries, those counts produce output costs of $124.00 USD on Claude Opus 5.5 and $7.75 USD on Claude Haiku 5.5 at its long-prompt prices (for prompts over 100,000 tokens).